To let users follow Claude Fable 5.2 through a long series of tool calls, do two things: request the text of its progress updates, and render the `thinking` blocks between calls that have content. For a brief summary of each update, send the beta header `thinking-display-updates-2026-08-18` and choose `"updates"`. For the updates plus summarized reasoning, choose `"summarized"`. Both are values of `thinking.display`, whose default, `"omitted"`, leaves the blocks empty.